A subtitle-production studio's PHP launcher takes an API key as an input when a job starts, and that job must reach Claude with exactly that key rather than with whatever the machine has configured.

This is the case that the Anthropic PHP SDK's explicit constructor argument serves. Its form is `new Client(apiKey: 'your-api-key')`, where the string is a placeholder. In the launcher, the value arrives in a variable:

```php
use Anthropic\Client;

$client = new Client(apiKey: $jobKey);
```

`apiKey:` is meant only for situations where a specific key must be injected, and keys should not be hardcoded, so a real key never replaces the placeholder as a literal in the file. For local development, the preferred form is plain `new Client()`, which resolves `ANTHROPIC_API_KEY`, `ANTHROPIC_AUTH_TOKEN` or an `ant auth login` profile. The client is used for Claude Managed Agents calls under `$client->beta` in either case.